To get a reusable coding agent that runs on `claude-opus-5-6` and can write code, read files and search the web, a Python developer gives it a name, a model ID, a system prompt and the pre-built toolset. In the Claude Managed Agents beta, those four values are passed as arguments to `client.beta.agents.create`:

```python
agent = client.beta.agents.create(
    name="Coding Assistant",
    model="claude-opus-5-6",
    system="You are a helpful coding agent.",
    tools=[{"type": "agent_toolset_20260401"}],
)
```